# Worked example: a day with Claude Opus 5 fast mode in Claude Code

Priya is on a subscription plan and uses Claude Opus 5 in an interactive Claude Code terminal session. She wants quick replies for live debugging, so she uses fast mode, which trades a higher cost per token for speed.

**Morning.** A new session opens with the `↯` icon already showing. Priya ran `/fast` yesterday, and on the Anthropic API an interactive session's fast mode choice persists by default on a supported model. Had she moved to Fable 5.2, it would have persisted only if she had turned it on while using Fable 5.2.

**Midday.** The icon goes gray. She has reached the fast mode rate limit, which is counted separately from standard speed. Her requests continue at standard speed and pricing, and fast mode re-enables automatically once the cooldown is over. Running `/fast` during the wait would have disabled it manually.

**Afternoon.** A notification reads "Fast mode disabled · Out of usage credits". This time Claude Code has turned fast mode off in the session, so she needs `/fast` to turn it back on. Her saved preference is unchanged.

**Evening.** Priya wants to report something odd she noticed. Fast mode for Claude Opus 5 is a research preview, so the feature can change with feedback, its pricing and availability are not fixed, and the API configuration beneath it may evolve. She sends her report through Anthropic support.